**Reviewing a teammate's agent: what sentence nudges it toward simultaneous calls?**

Our Claude API agent has several independent lookup tools, and I'd like Claude to request them together more often. Before I invent wording, does Anthropic suggest any?

**Answer:** Yes. On Claude 4 and later models, put this sentence in the system prompt:

```text
For maximum efficiency, whenever you need to perform multiple independent operations, invoke all relevant tools simultaneously rather than sequentially.
```

It encourages parallel tool use, meaning several `tool_use` blocks in one response. The instruction is scoped to operations that are independent of each other. Those models already make parallel calls by default when a request benefits from multiple tools, so the sentence raises the likelihood of an existing behavior. A longer, stronger prompt is recommended if the default proves insufficient.